# Design note: keeping a Claude Approvals rule safe when a classifier can't answer

**Context.** Our repository uses Claude Approvals, in public beta for Team and Enterprise plans. The custom classifier `repo/change_risk` rates a pull request `low`, `medium`, or `high`, and we want a `low` rating to reduce the number of approvers.

**Decision 1: where the condition goes.** A rule depends on a classifier when the classifier's name appears in the rule's `if` or in an `override` entry's `if`. We use an override. If a run gives no answer, Approvals applies the verdict on the rule itself, so that verdict must be the strict one.

```yaml
# .claude/approvals.yml
version: 1
rules:
  - purpose: "Two people. One is enough when the risk is low."
    paths: ["**"]
    verdict: { claude: comments, seats: 2 }
    override:
      - { if: "repo/change_risk = low", verdict: { claude: comments, seats: 1 } }
```

The default is two seats, and only an answer of `low` reduces it to one. Reversing the arrangement would leave a single approver as the outcome of a run with no answer. Should we need to react to the way a run ended, conditions can compare the classifier with `error` or `incomplete`.

**Decision 2: how the model is named.** The `model` key in the classifier's `def.yml` has two options, each with a drawback:

| Value | Consequence |
| :- | :- |
| A model family, such as `opus` | The model, its cost, and its answers can change with no pull request |
| An exact model ID | The classifier stops loading when that model is retired |

We name the family and accept that ratings may shift without a change in the repository.